**Comparison: Stricter and Looser AI/ML Positions in the Cold-Start Interview**

When the cold-start-interview skill of Anthropic's commercial-legal plugin (claude-for-legal repository) builds a team's playbook of contract positions, it offers a range of answers on AI/ML training rights. The skill describes this as the fastest-moving SaaS clause right now and cautions that a team lacking a position inherits the vendor's default. The table sets the options for all seven dimensions side by side.

| Dimension | Stricter option | Other options |
|---|---|---|
| Explicit training grants | Hard no | Acceptable if narrowly defined; don't care |
| Implicit grants via privacy-policy incorporation | Refuse if the policy can change unilaterally | Acceptable; don't care |
| Anonymization standard | Require a named standard (GDPR Recital 26, HIPAA Safe Harbor) | Accept "anonymized" without a definition; don't care |
| Competitive contamination | Require a competitive-isolation commitment when the vendor serves competitors | Case-by-case; don't care |
| Opt-out scope and durability | Require an opt-out covering all AI uses that survives renewals and terms-of-service updates | Accept any opt-out; don't require |
| Output ownership | Require that the customer owns outputs | Accept vendor retention of outputs as training examples; don't care |
| Downstream regulatory chain | Require the vendor to surface EU AI Act, FTC §5 and state AI law exposure | Don't require |

Several stricter options carry a condition. The refusal of implicit grants applies where the privacy policy can be changed by one party alone, and the isolation commitment applies where the vendor also serves the team's competitors. The strict opt-out has two parts, breadth across every AI use and survival over time. The regulatory dimension is the only one framed as a two-way choice between requiring disclosure and not requiring it.